`report.html` is the file where the details of an eval appear in the `/claude-api build-eval` workflow of the `claude-api` skill. The user opens it to view the individual cases, the prompts and the per-case scores for their Claude app. In chat, the workflow prefers to give the path to `report.html` with a one-line headline. It mentions one or two specific cases in chat only when there is a reason for the user to look at those first.